A small team behind a meal planning assistant decides to skip tracking Anthropic's open cases. Their plan is to wait for a nudge whenever a deadline gets close.

That plan can miss cases. The nudge they have in mind is a Safety Notice, a message from Anthropic about Safety Cases (cases about flagged messages) or about the organization. A Safety Case with no file in the organization's Case bucket gets no automatic reminder, so Safety Notices can't be relied on to surface every open case. A Safety Case closes as `window_ended` if Anthropic gets no valid response within 7 calendar days of `created_at`.

The team should poll the Safety Cases API, a beta part of the Compliance API on Claude Platform, for the cases themselves. Regular listing with `updated_at[gte]` lets them track each case whose `status.type` is `open`.